In a newsroom research tool, editors want to click on one helper agent, read what it has done so far and then watch it work. The developer tried filtering the main feed by helper and got only status changes and messages. The tool runs a multiagent session on Claude Managed Agents (beta), where each subagent has its own thread, a separate event stream with its own conversation history.

Two per-thread endpoints fit. `GET /v1/sessions/{sid}/threads/{tid}/events` lists a thread's events, which suits the history view. `GET /v1/sessions/{sid}/threads/{tid}/stream` streams them, which suits the live view. The Python SDK calls are:

```python
history = client.beta.sessions.threads.events.list(thread_id, session_id=session_id)
stream = client.beta.sessions.threads.events.stream(thread_id, session_id=session_id)
```

Both take the thread ID first and `session_id` as a keyword, and the SDK adds the `managed-agents-2026-04-01` beta header itself.